The lead of a trial running at several hospitals worries that lab results from different sites and different months won't be comparable.

The FDA clinical protocol template in the anthropics/healthcare clinical-trial-protocol skill handles this under laboratory evaluations in Section 8.1, Efficacy Assessments. The protocol should specify laboratory methods that allow appropriate longitudinal and cross-sectional comparison, meaning comparison over time and across groups. The template's examples are a consistent laboratory method throughout the study and a single, central laboratory for multi-site studies.

Two further items belong in the same discussion. Compliance with the Clinical Laboratory Improvement Amendments (CLIA) of 1988 should be addressed, and if such compliance is not required, a brief discussion should explain why. The protocol should also say whether any laboratory tests to be used, such as diagnostics, are being developed concurrently or are commercially available.